**Q: I use Claude in my web browser. Can I just switch on the 10x Genomics integration there?**

You'll need to download the Claude Desktop App first. The 10x Genomics integration is offered as a desktop extension inside that app, and it depends on Claude's ability to use local connectors through a desktop extension. After the app is on your computer, you add the extension from within it under Settings > Extensions and authenticate with your 10x Cloud Analysis account. This applies on Team and Enterprise plans too: team members download the Claude Desktop App to get access.